Phase 3 of `/plugin-dev:create-plugin`, named Detailed Design & Clarifying Questions, carries the warning "This is one of the most important phases. DO NOT SKIP." and is labeled CRITICAL. In this phase of creating a Claude Code plugin, Claude identifies the underspecified aspects of each component in the plan. It presents all its questions to the user in organized sections, one per component type, and waits for answers before moving to implementation. The output is a detailed specification for each component.